Before each merge, a mobile app maintainer runs a linter, asks for a deeper review, checks style rules and writes up the results. She would like one typed instruction in Claude Code to cover all four steps.

The multi-component workflow pattern in the plugin-dev plugin's command-development skill combines agents, skills and scripts in one slash command. Its example review command runs in four phases:

```markdown
---
description: Comprehensive review workflow
argument-hint: [file]
allowed-tools: Bash(node:*), Read
---

Target: @$1

Phase 1 - Static Analysis:
!`node ${CLAUDE_PLUGIN_ROOT}/scripts/lint.js $1`

Phase 2 - Deep Review:
Launch code-reviewer agent for detailed analysis.

Phase 3 - Standards Check:
Use coding-standards skill for validation.

Phase 4 - Report:
Template: @${CLAUDE_PLUGIN_ROOT}/templates/review.md

Compile findings into report following template.
```

The `!` with backticks runs bash, and `allowed-tools` permits `node` commands and reading files. `${CLAUDE_PLUGIN_ROOT}` resolves to the plugin's absolute path, which locates the lint script and the report template.